**`whole_days_only` (400)**

`whole_days_only` is a 400 error code that Claude for Government can return to a tenant usage key (beta) calling the Analytics API. It concerns the time parameters. Set `starting_at` and `ending_at` to midnight UTC, and either leave out `time_bucket_width` or set it to `1d`. This request uses valid times:

```http
GET https://<claude-for-government-host>/gateway-api/v1/organizations/analytics/cost?starting_at=2026-10-01T00:00:00Z&ending_at=2026-11-01T00:00:00Z&group_by[]=organization_id
x-api-key: <your-tenant-usage-key>
anthropic-beta: analytics-usage-cost-2026-08-24
```

Hourly figures need an organization's key.